While reading proxy logs at a marketing agency, Ines sees that people's chats ask the provider to keep cached content for an hour, yet the report that runs by itself every morning asks for a shorter time on part of its request. She suspects the proxy is corrupting something.

Both patterns are expected from Claude Desktop on 3P (third-party). In the Claude tab, the main conversation's prompt caching breakpoints (`cache_control`) ask for a one-hour lifetime:

```json
"ttl": "1h"
```

In Claude Desktop 19.28495.1 or later, a run that a scheduled task's schedule starts can ask for five minutes for the conversation, while still asking for an hour for the tools and the system prompt. Ines's proxy is the LLM gateway, and its job is to forward these `cache_control` fields as they arrive or translate them for the upstream provider.